Claude via AWS AI Factories runs inference entirely in the customer's own data center, so prompts and outputs stay on premises by default. Anthropic illustrates this with a hypothetical bank operating in a country where regulations require account records to remain in the bank's own data centers. Such a bank could work with Claude on critical tasks like fraud prevention or anti-money laundering investigations that need to correlate sensitive financial activity across millions of transactions.